**Design note: linking the owning organization to its own Linked billing app**

*Context.* Our app uses Linked billing, part of the Claude Platform OAuth beta, where an organization links to the app and pays Anthropic for the Claude API requests we bill to it. For testing, we want to link our own organization, the one that owns the app.

*What is allowed.* A test user links an organization where they have the Admin or Billing role. Until the app is live, the owning organization qualifies.

*The narrower case.* Anthropic can limit an organization to billing customers. Under that limit, a link to the owning organization works only while the app's status is **Testing**. Once the app is published, requests billed through that link receive `linked_billing_required`.

*Why the status names matter.* The OAuth apps page in the Claude Console shows **Testing** for an unpublished app, **In review** while Anthropic reviews the app or a change, **Not approved** when that review did not approve it, and **Active** once it is live and open to any eligible customer. Publishing and going live are therefore separate points. For a limited organization, the self-link stops working at publication, which is the earlier one.

*Cost.* These test requests are not free. Anthropic charges a test user's organization for requests billed to it, exactly as it would a customer, so self-linked tests are charged to us.

*Decision.* We use the self-link during **Testing**. If our organization is limited to billing customers, nothing we run after publishing will depend on that link.